**Extended thinking combined with a prefill**

Extended thinking is requested in the Claude Messages API by setting `thinking.type` to `enabled`. On Claude 4.5 and earlier models, a request can include that setting along with a prefill, which is an `assistant` message you write and put last in `messages`. The prefill causes no error in this combination. Instead, the API treats thinking as off, and the response contains no `thinking` block. A successful response therefore doesn't show that thinking took place.